**If I add a bare `mcp_toolset` with no settings at all, what behavior do I get?**

Two defaults apply in Claude Managed Agents (beta). Suppose the agent's `tools` array holds only this for a Model Context Protocol (MCP) server:

```json
{ "type": "mcp_toolset", "mcp_server_name": "github" }
```

First, every tool that the server exposes is enabled. Second, the toolset's permission policy is `always_ask`, meaning that the user has to approve each tool call before it runs. The agent therefore has the full tool list but waits for approval on each call. You can change the approval behavior through `permission_policy`. Amazon Bedrock is the exception here, because its default permission policy is different.